Reporting a tool failure to Claude can produce another request for the very tool that just failed. On the Claude API, a `tool_result` block carrying `is_error: true` might be followed by a new `tool_use` block naming that same client tool. If the underlying service is still down, code that simply executes every call and returns every error could repeat the cycle. Anyone writing the loop by hand should therefore count these repeated attempts and limit the number of retries that the loop allows.